**Writing large numbers in Claude Code settings values**

A value written as `64_000` means 64000 to Claude Code, and one written as `2e3` means 2000. The first form uses an underscore as a digit separator, and the second is scientific notation. Both are valid for the numeric environment variables that Claude Code reads, a group that includes retry counts, token budgets, and timeouts. Check the individual variable before using them, because any variable noted as taking plain digits only is excluded from this rule.